# Glossary: skill vocabulary for Claude Managed Agents

**Prompt.** An instruction that lives at the level of one conversation and serves a one-off task. When the conversation ends, the next one needs the instruction again.

**Skill.** A reusable, filesystem-based resource that gives an agent domain-specific expertise: workflows, context and best practices. This expertise turns a general-purpose agent into a specialist. Skills load on demand. When you notice the same guidance being supplied in conversation after conversation, a skill is the right container for it, and a prompt remains the right tool for a single task.

**Pre-built Anthropic skill.** One of the two skill types. Anthropic supplies these for common document tasks involving PowerPoint, Excel, Word and PDF files. The reference is a plain name:

```json
{ "type": "anthropic", "skill_id": "xlsx" }
```

**Custom skill.** The other skill type, created inside your organization through the Skills API. The reference is the `skill_id` that the Skills API gives it, optionally with a `version`:

```json
{ "type": "custom", "skill_id": "skill_abc123", "version": "latest" }
```

**Attached skill.** A skill listed in the `skills` array of the agent definition. Both entries above go in that array.

**Repository skill.** A skill loaded from a GitHub repository that is mounted on the session.

**Automatic use.** The behavior shared by both delivery routes. Whether a skill was attached through the array or loaded from a mounted repository, the agent uses it on its own when the skill is relevant to the task at hand.